# Reading notes: what `/eval-builder` reports and what each part means

`/eval-builder` is a public beta command in Claude Code v2.1.346 or later, available on a Claude subscription. It evaluates `/code-review` against past pull requests and can also evaluate a custom Claude Approvals classifier. Three parts of its output call for careful reading.

## `more than chance`

Code review scores, which are recall (known bugs caught) and noise (average comments on a pull request with no known bug), can vary between identical runs. After you add a rule to `REVIEW.md`, the file of review rules, and rerun the eval, Claude states whether the scores changed by `more than chance`. It also gives a recommendation on whether to keep the rule.

## Totals for the final check

Part of a larger test set reports less detail than the rest. Once the set holds 20 pull requests that introduced a bug, about a third of it is kept as a final check, and only its total scores appear. A rule is written with particular missed bugs in view, so these totals show whether it carries over to bugs you didn't write it for.

## `Right` and `Wrong`

A classifier eval, started with a command such as `/eval-builder classifier change_risk`, produces a different summary. This one is shortened:

```text
Right       5 of 6 answers (83%), each by more than half of its case's 3 reviews
Wrong       pr-2092 (high, expected risk = low)
```

`Right` gives the count and percentage of correct answers, here 5 of 6 or 83%, each reached by more than half of its case's 3 reviews. `Wrong` names the pull request that was missed, followed by the classifier's answer (`high`) and the expected one (`low`).